**Trimming old reasoning in a proof assistant**

To keep requests lean, a math-proof assistant asks the Claude API to drop earlier thinking and stale tool results. Those settings worked until the team started uploading only each new step; now every call returns a 400.

The trimming is context editing, and the new upload pattern is message threads, a Messages API beta (header `message-threads-2026-08-12`) that holds the conversation server-side. Exactly one context edit is accepted alongside `thread`:

| Edit | Result with `thread` |
| --- | --- |
| `clear_thinking_20251015` with `keep: "all"` | Supported |
| `clear_thinking_20251015` with another `keep` value | 400 error |
| `clear_thinking_20251015` with no `keep` | 400 error |
| `clear_tool_uses_20250919` | 400 error |

To stay on threads, remove `clear_tool_uses_20250919` and write `keep: "all"` explicitly. To keep the original trimming, omit `thread` and send the full conversation on each turn.